**Decision guide: is Remove RBAC Group Member the right call?**

Someone needs to leave an RBAC (role-based access control) Group, and the question is whether the Claude API's Remove RBAC Group Member endpoint can do it. Four questions settle the matter.

**Is the organization a Claude Enterprise organization?** If it is not, stop here. The RBAC Groups API is available to Claude Enterprise organizations and to no others, and this endpoint belongs to that API.

**Did an identity provider provision the group?** Such groups have the source type `"scim"`. The API has no ability to alter who belongs to them, which rules out removing a user from one with this endpoint. For groups of any other source type, continue.

**Is the goal to remove one User from one group?** That is what the endpoint does. Each request names a single group and a single user:

```
DELETE /v1/organizations/rbac_groups/{rbac_group_id}/members/{user_id}
```

**Are both IDs on hand?** The path calls for two strings. `rbac_group_id` identifies the RBAC Group, and `user_id` identifies the User being removed. The request cannot be built from only one of them.

An administrator in a Claude Enterprise organization who has a group outside the `"scim"` source type and knows both IDs can send the `DELETE` request. An administrator in the same organization whose group has source type `"scim"` cannot make the change through the Claude API.